**Evidence: what to ask Claude Code for after a check**

Evidence, when Claude Code checks its work, means the command Claude ran together with its output, or the screenshot it took. Ask for it whichever kind of check you use, whether a prompt instruction, `/goal`, a `Stop` hook or `/code-review`. The statement "All tests pass" tells you very little by itself, and reading the output is quicker than rerunning the check. If you weren't watching the session, that output is the only evidence you have.